Two conditions let a cheaper setup displace the current choice late in an eval-driven cost search for a Claude app: it has to pass, and it has to do so under the current choice's cost. Only one candidate gets this chance once the prompt has been tuned. It is either the same model with effort lowered a notch, or the next tier down at the effort level that just passed. This one-cell check, which is no renewed search, is the down-left re-probe.